A chat in Claude suggests a note-taking connector to someone who has no account with that service. The person adds it and picks an option in a dialog box. The authorization server that runs the connector's login creates the account after signing them in with Claude, and they land back in Claude already connected. Adding from the listing works the same way. The option is **Continue with Claude**, part of signing in with Claude (beta), available once Anthropic enables it at the developer's request, though not shown to everyone.